Data residency on the Claude API, set through `inference_geo`, controls where inference runs. It is available in both the Messages API and Managed Agents, with one shared model list:

- Claude Fable 5.2, 5.1 and 5
- Claude Mythos 5.2, 5.1, 5 and Claude Mythos Preview
- Claude Opus 5.6, 5.5, 5, 4.8, 4.7 and 4.6
- Claude Sonnet 5.6, 5.5, 5 and 4.6
- Claude Haiku 5.5